A team that learns of a vulnerability in its code also needs a way to repair it. Anthropic pairs the two steps in one product: a scan of the team's codebases turns up vulnerabilities, and a targeted patch is drafted for what was found, giving the team a proposed fix to review beside each finding. That product is Claude Security, which entered public beta for Enterprise on April 30, 2026.